**Getting more consistent, higher-quality output from Claude**

A developer whose prompts return uneven or disappointing results should check how much the prompt leaves open. When Claude has to interpret every detail, nothing steers it toward the intended result. The remedy is to write down what is wanted, either as guidelines for the output or as steps to follow. Claude Academy's Building with the Claude API course calls this being specific, and presents it as one of the most effective ways to raise both consistency and quality.